Of forty kiosks running a theme park's ride-information assistant, one cannot obtain Claude API credentials. Its software and configuration are identical to the others. The only oddity is that its on-screen clock runs a few minutes ahead.

That detail matters in Workload Identity Federation (WIF), because Anthropic checks the time claims of the JWT presented for exchange. `exp`, the expiry, must be in the future. `nbf` and `iat`, the not-before and issued-at times, must be in the past. The allowed skew window is only 30 seconds, and drift on the workload host's clock can make Anthropic reject an otherwise valid token.

The response says just `Authentication failed`. To confirm the cause, the technician decodes the JWT, compares the three claims with the true current time, and corrects the kiosk's clock.